A user submits a prompt to a chatbot and waits for the generated reply to arrive. The shorter that wait, the faster the model is responding, and speed of this kind is crucial in chatbots, real-time applications, and interactive experiences. In generative AI and large language models, the interval from submitting the prompt to receiving the output is called latency.